`Invalid claude_gen_file_id format: '...'` is what the Claude Compliance API's generated-file endpoints (`/v1/compliance/apps/chats/generated-files/*`) return when the ID in the path is in a form they do not accept. This example shows the message for a `claude_chat_...` value:

```text
Invalid claude_gen_file_id format: 'claude_chat_01H5CWunD7RpVJ5bHa8RCkja'
```

The file endpoints (`/v1/compliance/apps/chats/files/*`) use `Invalid claude_file_id format: '...'` instead. Both are 400 `invalid_request_error` responses. When the endpoint was already the correct one, the ID was truncated or altered, so copy it again from the response that returned it.